If the Compliance API cannot read the tags on a local session, the request fails with a 503 and tells the client how long to hold off. The number of seconds in `retry-after` is a minimum for the exponential backoff delay, and the repeated request carries the same `page` cursor as the one that failed. The type is `overloaded_error`, and the full message is:

```text
The tags of one or more sessions can't be read right now. Try again after the number of seconds in the `Retry-After` header.
```